**I believed progress notes from Claude Fable 5.1 show up automatically on the Claude API. Is there really something to switch on?**

There is. The notes Claude Fable 5.1 writes between tool calls, covering what it just found and what it's doing next, are returned as progress-update `thinking` blocks, and `thinking.display` decides whether those blocks have content:

- `"omitted"` is the default and leaves them empty.
- `"updates"` fills them. It's in beta and requires the `thinking-display-updates-2026-08-18` header.
- `"summarized"` returns the notes along with summarized reasoning.

When you set `display: "updates"`, have your client render each non-empty `thinking` block as a status line. A request that leaves `display` alone isn't asking for the notes, so they might not be reaching your users.